Priya runs a nightly script on freshly created build machines. Each run calls `claude -p` to draft a changelog using a skill enabled on her claude.ai account, but on slow networks the first prompt sometimes runs before that skill has arrived.

Her script sets `CLAUDE_CODE_SYNC_SKILLS=1`, which makes Claude Code download the account's skills and requires claude.ai authentication. On a machine that hasn't synced skills before, a `-p` run also waits for the skill list. `CLAUDE_CODE_SYNC_SKILLS_WAIT_TIMEOUT_MS` controls the length of that wait in milliseconds, and its default is 5000. Once the time is up, the first query runs with whichever skills have arrived so far, which matches what Priya sees. She extends the wait to 20 seconds:

```bash
export CLAUDE_CODE_SYNC_SKILLS=1
export CLAUDE_CODE_SYNC_SKILLS_WAIT_TIMEOUT_MS=20000
claude -p "Draft the changelog"
```